**Our metrics backend takes HTTP and our log pipeline takes gRPC on a different host. Can Claude Code send each kind of telemetry to its own place?**

Yes. Enable telemetry, set both the metrics and logs exporters to `otlp`, and use the per-signal protocol and endpoint variables, which have `METRICS` or `LOGS` in their names:

```bash
export CLAUDE_CODE_ENABLE_TELEMETRY=1
export OTEL_METRICS_EXPORTER=otlp
export OTEL_LOGS_EXPORTER=otlp
export OTEL_EXPORTER_OTLP_METRICS_PROTOCOL=http/protobuf
export OTEL_EXPORTER_OTLP_METRICS_ENDPOINT=http://metrics.example.com:4318/v1/metrics
export OTEL_EXPORTER_OTLP_LOGS_PROTOCOL=grpc
export OTEL_EXPORTER_OTLP_LOGS_ENDPOINT=http://logs.example.com:4317
```

Here metrics travel over `http/protobuf` to port 4318 at the `/v1/metrics` path, while logs go over `grpc` to port 4317 on another host. Export the variables before running `claude`.